**No shell tool on Windows, and faster commands, in Claude Code**

Windows users can end up giving Claude no shell tool at all: a deny on Bash may switch off the PowerShell tool as well. Claude Code 2.1.287 alerts you at startup when that situation occurs. The same Windows release also dropped a subshell that used to run ahead of each command, and this removal improved the speed of the Bash tool.